**A covered button on a laptop**

Noor skipped all edge spacing in her expense-approval card, reasoning that her accountants use only laptops and that such spacing is for phones. Then one of them sent a screenshot: Claude's message box was lying over the Approve button.

The card is an inline MCP App, an interactive interface embedded in Claude's conversation. Safe areas, the regions that Claude's own interface doesn't obscure, aren't mobile-specific. On web and desktop, the composer where users type messages can overlay the bottom of an inline app.

Noor should avoid placing interactive controls flush against any edge. She can read the pixel values in `hostContext.safeAreaInsets.{top, right, bottom, left}` and apply them as padding on her root container.